**AWS Marketplace billing for Claude, with Anthropic running the service: which product?**

*We'd like Anthropic to operate the service but pay through AWS Marketplace. I started setting up Bedrock, then wondered whether I'm in the wrong place.*

The product matching that description is Claude Platform on AWS: Anthropic operates it, and billing goes through AWS Marketplace. Claude in Amazon Bedrock is a different offering. It serves the Messages API on Amazon Bedrock's `bedrock-mantle` endpoint and runs on AWS-managed infrastructure that Anthropic personnel cannot access. The deciding question is who you want running things. For Anthropic-operated, choose Claude Platform on AWS; for AWS-managed, stay with Claude in Amazon Bedrock.